**`DISABLE_AUTOUPDATER` and Claude Code auto-update**

Setting `DISABLE_AUTOUPDATER=1` lets you control when Claude Code upgrades apply.

```
DISABLE_AUTOUPDATER=1
```

Auto-update downloads new versions in the background and applies them on the next launch, never in the middle of a session. Because a new version typically changes the system prompt or tool definitions, the prompt cache cost of an upgrade shows up as an uncached first turn after you restart.